The Lex writing platform uses Claude to give feedback at two levels, according to Anthropic's case study. With AI-powered comments, users can tag the AI in a comment to get specific feedback or revisions on highlighted text. With high-level document feedback, Claude gives comprehensive feedback that identifies weak arguments and suggests improvements.